The only development officer at a community theater has a crowded month. She needs new sources of grant money, has a proposal to write, and owes a report to a foundation. She has also been asked to help promote the season, fill a vacant position, and prepare for a trustees' meeting. Her question is how much of this one tool can help with. The Claude for Nonprofits plugin, a set of skills and connectors for Claude, covers each of those kinds of work. In fundraising, its support runs from finding funders through proposals and reports. Beyond fundraising, the plugin takes on work in marketing, hiring, and board support. Before using those skills, she should ask Claude to map where the theater keeps its information, because the other skills build on that map.